An on-call engineer at a game studio wants an alert whenever a test of the company's own encryption key for Claude goes badly. Today she finds out only when a colleague mentions it in chat.

She can poll the Compliance API activity feed of the Claude API for `org_external_key_validated`. This activity records that a CMEK external key config was validated against the customer's KMS, the service that backs the key.

```http
GET /v1/compliance/activities?activity_types[]=org_external_key_validated
```

The field to watch is `validation_result`, which reports the outcome of the encrypt/decrypt roundtrip. It takes one of three values: `"success"`, `"failure"` or `"unspecified"`. The presence of the activity alone does not show that the roundtrip worked, so her alert fires on `"failure"` and handles `"unspecified"` separately. The alert text includes `external_key_id` to identify the config involved.